**Finding out where a Zoom Layers app is running**

A Zoom app may sit in the default sidebar panel, run in immersive team or presentation mode, or act as an off-screen-rendered virtual camera. Those three states are reported as `inMeeting`, `inImmersive` and `inCamera`. The app does not set the value by hand: it updates when `runRenderingContext()` is called, and it reverts to `inMeeting` once `zoomSdk.closeRenderingContext()` returns the app to the sidebar. The Zoom plugin's Layers API reference in anthropics/knowledge-work-plugins reads it as `runningContext` from `zoomSdk.getRunningContext()`.

```javascript
const { runningContext } = await zoomSdk.getRunningContext();
```